A protected resource never needs a client to hold a refresh token, so a Model Context Protocol (MCP) server has no reason to name the refresh token scope when it states what access demands. In concrete terms, a server in the role of an OAuth 2.0 Protected Resource leaves `offline_access` out of the `scope` parameter in its `WWW-Authenticate` headers. That SHOULD NOT recommendation appears in SEP-2207, "OIDC-Flavored Refresh Token Guidance," from 2026-02-04, which preserves the design as accepted and defers to the live specification.